Luis coaches runners and sells training plans through a Squarespace store. Over one weekend he met a new client at a race, and a longtime client told him that her details had changed. He wants his customer list to reflect both before he forgets.

Keeping customer contacts up to date is one of the things the Squarespace plugin for Claude does for people already selling on Squarespace. The plugin handles contacts with four tools:

- `squarespace_create_contact`
- `squarespace_get_contact`
- `squarespace_query_contacts`
- `squarespace_update_contact`

Between them they cover creating, getting, querying and updating contacts. Luis can ask Claude to add the new client and to update the longtime one, in the same conversation where he can also see his latest orders or change a product.